**Q: Some of our user profiles are `passthrough`. Will enrollment links get those companies ZDR like everyone else?**

A: They won't. A `passthrough` user profile represents a company that buys API access from you, and such a company can't get zero data retention (ZDR) through the Claude Platform path in which end customers apply to Anthropic from a vendor's enrollment link. That application is meant for established, publicly verifiable companies that have a direct agreement with you and use your product for their own internal business use. Leave your `passthrough` companies off the list of customers you send links to.